# Questions and Answers: Data Flow in Self-Hosted Claude Managed Agents

These answers cover self-hosted Claude Managed Agents, which Anthropic announced in private beta on November 12, 2026, for running agents in a customer's own cloud or on-premise.

**Where is session history kept?**
It is stored in the customer's own database. It lives as an event log outside the sandbox, the place where the agent's code runs, because the sandbox is kept separate from the harness that calls Claude.

**Must one sandbox last for an entire run?**
No. Thanks to that separation, an agent does not rely on a single sandbox surviving the whole run, and sandboxes are started only when a tool requires one.

**Who receives requests to Claude?**
The customer picks among Anthropic directly, its own gateway, or its cloud provider: Amazon Bedrock, Google's Agent Platform, or Microsoft Foundry.

**Does zero data retention apply?**
If the organization has zero data retention (ZDR) in place with Anthropic, requests sent to Claude are treated under it the same way as any other Messages API call.

**How do credentials reach a request?**
Vaults are designed so that credentials stay out of the sandbox. For MCP tools and supported API calls, the credential is added by a proxy that sits outside the sandbox. Self-hosting customers may also store credentials in a secrets manager of their own.

**What can be reviewed afterward?**
Managed Agents keeps a record of each step an agent took, covering the tool calls it made and what came back from them. That record can be exported over OpenTelemetry to monitoring tools a team already runs, so agent activity appears alongside the rest of its systems.